A file edit slipped past the check that Hana's team pushes to Claude Code as a hook from the Enterprise Admin Console. Hana, a site reliability engineer, wants to find sessions that began without it.

She uses the log events in her organization's OpenTelemetry collector. She finds each `session.id` that has a `managed_settings_resolved` event whose `managed_settings.trigger` is `startup`, but no `hook_registered` event for her hook. Then she groups those sessions by `service.version`, the Claude Code version.

Versions before 2.1.336 ignore console hooks. They also leave out the computer's name, `host.name`, so Hana identifies those sessions by `enduser.id` or `process.owner`. For sessions on 2.1.336 or later, one cause is a computer that doesn't accept the organization's commands. Sessions that send no telemetry won't turn up in this search.